On a quiz-verification service, most questions finish promptly, while a handful run on and on and swell the monthly bill. The developer wants to trim those outliers.

Showing the model elapsed time on the Claude API targets that pattern. The task ends with the "Time matters here" sentence, and a clock like `[elapsed 252s]` is added before every request. On Humanity's Last Exam (HLE), these changes cut the average time of a single Claude Opus 5.5 agent at `medium` effort by 43% and its average cost by 37%. The typical question improved far less, 14% in time and 9% in cost. Averages moved more because a few very long questions were cut short.

A team setup, where a Claude Opus 5.5 lead can start helpers, responded differently on HLE. Its typical-question time changed by 3% or less, and its score showed no clear change.